A real estate startup plans an agent that opens county listing sites and gathers details on new properties. The team had assumed it would build the agent in Managed Agents, and it still has to choose a model. Both decisions depend on where Claude can operate a web browser.

The feature involved is the Claude API's browser use tool, which lets Claude drive a browser that the team's own application runs. It works on these models:

- Claude Opus 4.8 and later
- Claude Sonnet 5 and later
- Claude Haiku 5.5
- Claude Fable and Claude Mythos models

The tool isn't available in Managed Agents, so the original plan won't work for it. The team instead picks a model from the list, adds `{"type": "browser_toolset_20260801"}` to the `tools` of its Claude API requests, and runs the browser in its own application.